Developers building on SAP HANA can ask Claude Code for help with CDS generation, code templates, test data and the management of HDI containers. These four areas form the developer tools category of a plugin that wraps the open-source hana-cli project. The category is one of eight described in the Claude marketplace listing for that plugin, SAP HANA CLI.